**Q: Which types do I need to model to implement multi round-trip requests in MCP?**

Three. The 2026-07-28 Model Context Protocol specification builds Multi Round-Trip Requests (MRTR), the pattern by which a server gets extra input while handling a client request, on these core types:

- `InputRequests` holds the server's requests to the client, as a map keyed by identifiers the server assigns.
- `InputResponses` holds the client's answers, as a map using the same keys.
- `InputRequiredResult` is the result a server returns to signal that more input is needed before the request can be completed.

They fit together in order: the `InputRequiredResult` can carry an `InputRequests` map in its `inputRequests` field, and the client fills in `InputResponses` for its retry.